In a recipe-planning app, a user types "actually, make it vegetarian" while the assistant is looking up ingredients. The app tucks those words into the lookup's output. Claude Sonnet 5.5 replies that the tool result contained text posing as a message from the user, and it carries on with the meat dish.

This comes from the model's training against indirect prompt injection, which means malicious instructions delivered through tool results and other content read during a task. Claude Sonnet 5.5 sometimes mistakes a real user message for such an attack. Two placements can cause it: inside a `tool_result` block, or as a mid-conversation system message directly after a tool result. The model may ignore the message or ask the user to confirm it. On the Claude API, send the words as a text block after the last `tool_result` in the same user message.